Claude Opus 5.5 should be given the chart, screenshot, or diagram itself, in Anthropic's recommendation, rather than a prompt with its numbers copied in. The advice is one of several prompting habits that Anthropic suggests changing for this model. Anthropic notes that workarounds built for earlier models, such as transcribing a chart's values, may no longer be needed.